**Troubleshooting: Managed Agents rejects my web tool settings**

*Symptom.* In Claude Managed Agents, a request that configures `web_search` or `web_fetch` is refused. The API checks these settings on four kinds of request: creating an agent, updating an agent, and creating or updating a session that supplies `tools`.

*The message names a list and a number.* This is a 400 `invalid_request_error` for a badly formed domain, for example `allowed_domains.0: IP addresses are not supported; provide a plain hostname like "example.com"`. Counting starts at zero. Inspect that item for these causes:

- It is an IP address: IPv4, IPv6, bracketed, or shorthand such as `127.1`. Use the site's domain name.
- It is only a top-level domain or registry suffix (`com`, `co.uk`, `gov.uk`), or one label such as `intranet`.
- It is `localhost`, or it ends in `.localhost`, `.local`, `.internal`, `.localdomain` or `.invalid`.
- It contains whitespace or credentials, or a label begins or ends with a hyphen.

*The values look well formed.* Three checks depend on the search and fetch providers. An `allowed_domains` item is refused if Anthropic's crawler is not allowed to access it. In `user_location`, the object that localizes search results, an unsupported country produces a message ending in `user_location.country: not a country the search provider supports`, and `timezone` has to be a valid IANA time zone name.

*The agent was accepted, but the session fails.* Check whether the session runs in a cloud environment with `limited` networking. There, session create and update compare each enabled web tool's `allowed_domains` with the environment's `allowed_hosts` and return a 400 error for an item outside it. Add the host to `allowed_hosts`, or remove the item.